**Q: When a model doesn't know something, should I just keep asking again? I'd like a course that tells me what actually helps.**

Claude Academy's "AI capabilities and limitations" addresses this. It teaches that two things shape what a model knows: the knowledge cutoff and uneven training coverage. Recent material is a weak area, and so is anything rare, niche or contested. The course also teaches you to recognize when web search, retrieval or tool use is the fix. Suppose you ask about a recent development and get a confident but wrong answer. The course's approach is to identify that as a knowledge problem and apply a targeted fix, such as web search, instead of a generic retry.